**Same rival, very different buyers**

Jonah sells a data platform to two kinds of customers. On Tuesday he meets the security team of a large enterprise, and on Thursday the head of operations at a mid-sized company. His generic competitor comparison feels off target in both rooms.

Claude can tailor the comparison if the prompt names the audience. In Claude Cowork, Jonah adds a short phrase to his request for Tuesday's meeting:

```
Build a structured comparison for an enterprise security buyer: where we win, where they win, and where it's a draw.
```

For Thursday he swaps in "for a mid-market ops lead." With the audience stated, the win/lose framing shifts to what that particular buyer cares about. The competitor's pricing page, its datasheet and Jonah's positioning doc can stay the same, and only the audience phrase in the prompt changes.